# How to check a host app before upgrading the Claude Agent SDK for TypeScript from 0.3.327 to 0.3.335

Five changes in this range can break or alter code in a host, meaning the app that runs Claude Code through the SDK.

**1. Check which Claude Code you launch.** Version 0.3.333 made a breaking change: the `mcpServersDelivery` option began defaulting to `'initialize'`. With that value, `mcpServers` goes in the initialize request instead of on Claude Code's command line. If your app starts its own Claude Code older than 2.1.326 and passes stdio, HTTP or SSE `mcpServers`, update Claude Code or add this option:

```ts
mcpServersDelivery: 'argv'
```

**2. Recompile calls to `Query.setPermissionMode()`.** Version 0.3.332 made the method resolve with `{ mode }`, the permission mode now in effect, or with `undefined`. Anything that holds the promise as `Promise<void>` stops compiling.

**3. Move PDF image handling earlier.** Version 0.3.335 changed the Read tool's PDF page results. Take the images from `tool_result`, or inside a `PostToolUse` hook that the call waits for. Do not read them from `file.outputDir` afterwards.

**4. Revisit login error matching on macOS.** Version 0.3.329 changed the error for a Keychain that can't save a refreshed login. The `error` field became `invalid_request` in place of `authentication_failed`, and `api_error_status` became `null` in place of 401. A handler that tests for the old values no longer catches this case.

**5. Look for `CLAUDE_CODE_FORK_SUBAGENT=0`.** When that variable is set to 0, version 0.3.328 made subagents wait for their own subagents by default.